**Why the prompt keeps growing while a summary is pending**

Jonas moved his contract-review assistant to condensing its history behind the scenes at 50,000 tokens. His logs show prompts well above that figure, and he suspects a bug.

This is the expected tradeoff of background compaction on the Claude API, in which an on-demand summary request (beta `compact-2026-09-04`) runs while the conversation continues. Any turn sent before the summary is ready still carries the full history, so the prompt peaks higher than with threshold compaction (beta `compact-2026-01-12`), which summarizes inside the request that crosses the threshold.

In the Claude Cookbook's latency demo of November 2, 2026, a ten-claim conversation peaked at 69,755 tokens in the background, 55,674 at a 50K threshold, and 95,881 with no compaction. Jonas should request the summary early enough that the in-between turns still fit in the context window.